**Reference card: the named tools of self-hosted Claude Managed Agents**

Several similar names appear when you host the Managed Agents service yourself. This card separates them.

**`cma-server`** is the server. Its jobs are serving the API, running the agent loop, and storing agents, sessions, and session history. It also makes the model calls, sending each to the configured inference provider: the Claude API unless you choose Amazon Bedrock, Claude Models on Google Cloud (Google managed), Microsoft Foundry, or a model gateway of your own. An agent's shell and file tools never execute in it.

**`cma-server-admin`** is the admin CLI. Use it to create environments along with their environment keys. It supports Linux on x86-64 and Arm, and macOS on Apple silicon.

**`ant beta:worker`** is a worker command. Workers poll the server, take work from it, and run the shell and file tools in your sandboxes. An SDK worker is the other kind.

**`cma-sandboxes`** is a Helm chart. It starts each session's worker in its own pod, and the Docker Compose stack does the same with a container per session's worker.

**`bash`** is the agent's shell tool. The worker does not isolate it, so the container, pod, or VM around the worker is what supplies the isolation.

As for placement, the server, its database, the workers, and your applications are all inside your network. Applications call the server, workers poll it, and the server alone calls the inference provider for the agent.